**Gateway settings that don't follow you to another folder**

Ravi's team sends Claude Code's model traffic through an LLM gateway, and he has configured it in his shell. He opens a background session from a different folder than usual and finds that it has no gateway. Claude Code says so with one of these background session errors:

```
No LLM gateway: a gateway set in your shell isn't passed to a session opened from another folder
No LLM gateway: opened from another folder · respawn from <folder>
```

A gateway defined in the shell is not handed to a background session that was opened from another folder, even though it works for Ravi elsewhere. The second wording fills `<folder>` with a real location and tells him to respawn the session from there, which is the step he takes.